# Welcome note for an engineer joining a Claude Sonnet 5.6 team

Our services call Claude Sonnet 5.6, so here is what to know before your first ticket.

Anthropic's one-line summary of the model is "the best combination of speed and intelligence." It is built for well-scoped coding, agent, and enterprise workloads. Bug fixes, targeted code generation, data analysis, content creation, visual understanding, and agentic tool use are the typical jobs, and a ticket that matches one of them is a natural fit.

Plan features around its input and output types. A request can carry text and images, so a screenshot of a broken layout is valid input. The reply is always text, which rules out asking Claude Sonnet 5.6 for a redrawn image.

The string that names the model depends on where the request goes:

| Destination | Model ID |
| :-- | :-- |
| Amazon Bedrock (bedrock-runtime) | `global.anthropic.claude-sonnet-5-6` |
| Claude API, Claude Platform on AWS, Microsoft Foundry, Claude Models on Google Cloud (Google managed or Anthropic managed) | `claude-sonnet-5-6` |

The two AWS-related rows are easy to mix up. Only Bedrock takes the longer form, and Claude Platform on AWS takes the plain one.

To get a feel for the model, let Claude scaffold something disposable:

```text
/claude-api build a small app that uses claude-sonnet-5-6
```

When you later inherit prompts written for an earlier model, this command has Claude update them while limiting fixes to behavior you approve:

```text
/claude-api update this project’s prompts for claude-sonnet-5-6. Only fix behavior that I confirm.
```

As for dates, Claude Sonnet 5.6 came out on December 21, 2026 with the status Active (latest), and it will not be retired sooner than December 21, 2027.